For a blog post on how a chess-coaching app works, its developer is tracing one request from start to finish. The app's tools have schema enforcement switched on, and the developer wants to describe accurately what remains afterward.

Strict tool use, enabled with `strict: true` on tools in the Claude API, runs through a grammar pipeline. Only the JSON schema is cached there, for up to 24 hours since it was last used. The prompts that the app sends and Claude's outputs are not stored. For the chess app, the cached item is the schema of a tool such as `show_move`, not the coaching conversation.

The post should keep one caveat. The feature's eligibility for zero data retention (ZDR) is qualified, and restrictions apply to Covered Models.